**Listing Claude Managed Agents deployments from Terraform**

To read a list of Claude Managed Agents deployments into a Terraform configuration, use the public beta Anthropic provider (`anthropics/anthropic`) and its data source `anthropic_beta_deployments`. The results arrive in the read-only `items` list. Every argument can be left out; those available are `status`, `include_archived`, `agent_id`, `created_at_gte`, `created_at_lte`, `max_items` and `betas`. Because the provider is beta pre-release software, breaking changes may require updates to a configuration.

```hcl
terraform {
  required_providers {
    anthropic = {
      source = "anthropics/anthropic"
    }
  }
}

data "anthropic_beta_deployments" "list" {}
```